# Decision guide: catalog write, normal run or environment variable in the MCP Inspector

When the way the MCP Inspector reaches a server has to change, the setting belongs in one of a few places. The catalog mentioned here is the Inspector's file of named server entries.

**You want to save a server for later without contacting it.** Choose the CLI method `servers/add`. It belongs, with `servers/edit` and `servers/remove`, to the methods that write the catalog and connect to nothing. The positional command or `--server-url` that you pass describes what to store.

**You want to confirm that a server responds.** Adding an entry tests nothing, because its target is never contacted. Use a connecting method such as `initialize` or `tools/list`.

**A saved entry is out of date.** Choose `servers/edit`, which covers the target, `-e` environment values, `--cwd`, `--header` and `--protocol-era`, as well as renaming. It can also turn on DPoP, which sender-constrains the server's tokens:

```bash
mcp-inspector --cli --method servers/edit --server my-server --dpop
```

Catalog writes are refused with `--config`. An in-memory secret store additionally blocks `-e` values and `--rename`.

**CLI traffic to a remote HTTP/SSE server must pass through a proxy.** Set an environment variable. `HTTPS_PROXY` or `HTTP_PROXY` selects the proxy, the lowercase forms work too, and `NO_PROXY` exempts hosts.

**You work in the web client and need the same proxy.** Use those same variables, because the web client's backend honors them for remote HTTP/SSE servers as the CLI does.